Claude Code's recurring-work feature, in beta, sets work to run on its own. A user saves a prompt, repositories and plugins once. Claude Code then runs them in the cloud on any of three triggers: a schedule, an API call, or a GitHub event firing. Each run is a full session, which the user can open, follow and steer.